Anthropic's page for the Claude Team plan for scientists says that Claude rewrites fault-tolerant quantum circuits and verifies the changes. The claimed effect is that work which used to take specialists months per circuit can run largely on its own; no model version is named. A second computational use on the page is testing hypotheses by running numerical experiments, comparing the results against theoretical predictions, and generating publication-ready figures.